**Every example I've seen of Claude writing an investment memo uses Microsoft. Does it work for the smaller company I'm screening?**

Microsoft is only the example target. Claude's single-company investment memo workflow applies to any public company, provided it has sufficient data coverage. The memo is built entirely from publicly available data obtained through Claude's integrations, such as Daloopa and S&P Global, which need to be enabled and may each require a separate subscription or API key.

The result is a concise investment memo for a potential equity investment, suitable for investment committee review or as initial screening documentation. For a smaller company, data coverage is the condition to check.